**The export emailed when a personal Claude account closes**

The export link that Claude emails because a personal account closed differs from an ordinary one: the user cannot repeat the export to get a fresh link. If this link has expired or won't open, the user should contact Support soon, because the export can't be sent again once the account's data is deleted. An owner of the user's organization may need to reach out to Support on the user's behalf.